Dozens of tasks can run side by side, with a team collaborating on the results, when people pass work to Claude from within their workspace. Websites and presentations are what non-engineering employees produce this way, and engineers ship code. Anthropic gave this description on September 28, 2026 of how Notion uses Claude Managed Agents.